**Why did my last attempt get so little time?**

*Go, Anthropic SDK. My context allows 5 minutes, the first try hung for ages, and the retry died almost immediately.*

The retry inherited whatever was left. A context's timeout keeps running when the SDK retries, so those 5 minutes are shared by all attempts. To stop one attempt from consuming most of that time, give each attempt its own cap with `option.WithRequestTimeout()`, placed after the params:

```go
ctx, cancel := context.WithTimeout(context.Background(), 5*time.Minute)
defer cancel()

message, err := client.Messages.New(
	ctx,
	anthropic.MessageNewParams{
		MaxTokens: 1024,
		Messages: []anthropic.MessageParam{
			anthropic.NewUserMessage(anthropic.NewTextBlock("Explain goroutines briefly.")),
		},
		Model: anthropic.ModelClaudeOpus5_6,
	},
	option.WithRequestTimeout(20*time.Second),
)
```

Here no single attempt runs past 20 seconds, and the call as a whole, retries included, ends within 5 minutes.